A truncated or absent conversation summary with no accompanying error can occur when using threshold compaction (beta) in the Claude Messages API. One cause is a token limit on the request that is set too low, because the same limit applies to the summary. That setting is `max_tokens`, which C# and Go developers see as `MaxTokens` and Java and PHP developers see as `maxTokens`.